**The error format of Claude Managed Agents endpoints**

The standard Anthropic API error format is also the format of the Managed Agents beta endpoints. An error response has an HTTP status code and a JSON body with three top-level fields: `type`, `error` and `request_id`. The outer `type` is `"error"`. The nested `error` object has its own `type`, which names the kind of error, along with a descriptive `message`.

```json
{
  "type": "error",
  "error": {
    "type": "invalid_request_error",
    "message": "Description of what went wrong"
  },
  "request_id": "req_011CRv1W3XQ8XpFikNYG7RnE"
}
```